**Is there a Code with Claude talk about how Anthropic changed its engineering team once coding agents took over? Who gave it?**

The session you want is "Running an AI-native engineering org." The speaker is Fiona Fung, Leader for Engineering and Product for Claude Code and Cowork. Her Code with Claude session walks through how the bottlenecks changed at Anthropic, and it names three areas where that happened: review, ownership and hiring. Fung also covers the norms that were rewritten so that the organization could keep shipping after those bottlenecks moved.